A recruiter at a small agency has a single email address from a referral and needs to know who the person is, what they do and how to reach them by phone. The enrich-lead skill in the partner-built Apollo plugin for Claude Code and Cowork is made for this. It lives at partner-built/apollo/skills/enrich-lead/SKILL.md in the GitHub repository anthropics/knowledge-work-plugins.

The skill describes its job as "instant lead enrichment," meaning that it fills in the missing details about a person from one piece of identifying information. The user supplies a name, a company, a LinkedIn URL or an email. In return the user gets a full contact card with email, phone, title, company intel and next actions. For the recruiter, the referral's email address is enough to begin.